**Didn't GitLab start with Claude as an internal staff tool and only later put it into its product?**

The order was the reverse. According to Anthropic's case study on GitLab, the company first integrated Anthropic's API to add Claude to its product offerings. After that, GitLab steadily expanded its use of Claude across the organization, and more recently adopted Claude for Work to bring AI capabilities to its internal team members across a variety of functions. GitLab saw two separate opportunities: the Anthropic API for transforming what it sells to customers, and the Claude Enterprise plan for transforming its own internal processes.